Attacker infrastructure, the inbox, and the people and agents that attackers go after are the three fronts covered by one social engineering defense product on Claude Marketplace. Its listing assigns a named defense to each: dismantling the infrastructure falls to Digital Risk Protection, defending the inbox to Email Security, and hardening targeted people and agents to Human Risk Management. The platform that combines them is Doppel, which is powered by Claude.